# Design note: leaving `runc` in self-hosted Claude Managed Agents

**Context.** A Kubernetes deployment of self-hosted Claude Managed Agents may start with its sandboxes under `runc`, the standard container runtime, because its nodes cannot run a sandboxed runtime. This note covers what to plan for when gVisor or Kata becomes possible.

**Why move.** Under `runc`, sandboxes are ordinary containers and agents' commands use the same kernel as the node. A flaw in that kernel can let an agent control the node and every pod that it hosts. gVisor and Kata separate agents' commands from the kernel, and Anthropic's recommendation is to use one of them.

**What the move leaves behind.** Sessions from before the move keep running under `runc`. Their commands therefore still share the node's kernel until those sessions are ended.

**Cleanup plan.**

1. List the sandbox pods with their runtime class and node to see which show `runc`:

   ```bash
   kubectl -n cma get pods -l anthropic.com/role=sandbox \
     -o custom-columns=NAME:.metadata.name,RUNTIME:.spec.runtimeClassName,NODE:.spec.nodeName
   ```

2. Copy any files that you need out of the earlier sessions.
3. Archive those sessions to end them.

Steps 2 and 3 must happen in that order. Archiving deletes the sessions' `/workspace` volumes, so the copy has to be finished first.